Live engagement, reach and follower data can be brought into Claude from a social media analytics account through a plugin in the Claude marketplace. The account in question is the user's Socialinsider account, and the plugin that does the pulling carries the same name, Socialinsider. Its listing puts the step this way: "Pull live engagement, reach and follower data from your Socialinsider account."